Extended thinking changes what tool use allows in the Claude Messages API. With this deprecated mode on (`thinking.type: "enabled"` and a `budget_tokens` value), a request that forces a tool call returns an error. Thinking between tool calls is also restricted: it needs a beta. Both rules apply to requests that set a thinking budget on a supporting model such as Claude Opus 4.5.